The Files API lets a developer upload a PDF once and point Claude at it with a `file_id`, but that route falls outside the HIPAA eligibility of Claude's PDF support. The eligibility covers PDFs sent inline through the Messages API, meaning the document travels inside the request itself, for instance as base64-encoded data in a `document` content block. A PDF that Claude receives through the Files API does not qualify, even when it is the same file and the prompt is identical.